**`allowedEgressHosts` in Code sessions**

The Claude Desktop on 3P key `allowedEgressHosts` reaches Code sessions as managed policy, meaning it is translated into Claude Code managed settings that a separately deployed Claude Code policy can replace. It produces a network sandbox restricted to your hosts, `allowManagedDomainsOnly`, and `WebFetch` allow rules for the same hosts. Those allow rules don't block other hosts, and entries that are objects can apply differently. The sandbox doesn't run on every device. Even where it runs, hooks, local MCP servers, mods, and other processes run outside it.